The advisor tool and fallback models are both beta features, and each limits which other models a Claude Opus 5.6 request may name. For the advisor tool, the API rejects Sonnet models, Haiku models and Opus models before Claude Opus 5 as advisors. For fallback models, the `fallbacks` list (`Fallbacks` in C# and Go) may contain only permitted fallback models. A Messages API request to `claude-opus-5-6` that breaks either rule can return a 400 error.